A maths tutoring site shows students Claude's worked answers. The developer doesn't want pupils to see the model's preliminary reasoning, so he strips that text out with his own filter. He is considering stopping the reasoning altogether so that the filter can go.

That would solve the wrong problem. Turning off thinking makes Claude answer with no reasoning first, which lowers quality on tasks with several steps, and maths problems often have several. When the only aim is to hide thinking text from users, Claude Platform has a separate setting: set `display` to `"omitted"`, one of the display values in the thinking configuration. Thinking stays on and its text is kept out of view. He should not combine the two: when `thinking.type` is `"disabled"` or `"between_tools"`, the `thinking` object takes no other field.